Compliance and regulatory adherence is embedded directly into advisory agents in Anthropic's financial services guide to building autonomous AI agents. Bedrock's private endpoints deploy Claude agents fine-tuned on specific compliance policies. Pre-trade compliance then validates proposed trades against mandates, restrictions and risk limits, and it automatically generates required documentation, including MiFID II reports.